# Troubleshooting: 400 and 404 from List Plugin Installation Settings

This entry covers errors from `GET /v1/organizations/plugins/{plugin_id}/installation_settings` in the Claude API's Plugins API, the call that lists which members an organization-owned Plugin is for.

**Before anything else,** confirm that the organization can use the Plugins API. Only Claude Enterprise organizations have it. Claude Platform (Claude Console) organizations do not, and neither do organizations with HIPAA readiness enabled. Check also that the path holds a Plugin ID, which carries the prefix `plugin_`.

**404, and a member owns the Plugin.** Member-owned Plugins have shares and no installation settings, so this path answers 404 for them. The endpoint applies to organization-owned Plugins.

**400 after adding `organization_id`.** The query parameter takes an organization's UUID or its `org_`-prefixed ID. A value in neither format is rejected with 400.

**404 with a key that spans linked organizations.** A `read:org_audit` or `read:compliance_org_data` key created for all of a parent organization's linked organizations may use `organization_id` to read a child organization in place of the one where the key was created. The response is 404 if the named organization is not a child of the key's parent, or if the Plugins API is not available there.

**404 with any other key.** Keys outside that description, such as an Admin API key with only `read:plugins`, may pass nothing but their own organization's ID. Naming a different organization gives 404.

**The key has no organization of its own.** Such a key must send `organization_id` on every request to this endpoint.